**Q: Our customers send quote requests every which way. One guy literally texts a photo of a print with pen marks on it. Does Claude for Manufacturing have anything for that mess?**

It does: the `customer-inquiry-intake` skill in the Claude for Manufacturing plugin. It reads a customer RFQ (request for quotation) in whatever shape it arrived. The skill's description names a PDF drawing package, a 40-line spreadsheet, a portal export, a phone photo of a marked-up print, and a forwarded thread where the real requirement is four messages down.

From any of these it pulls specifications, quantities and dates into one consistent intake form. Every field on that form is traceable to the file and page it came from.